**Q: New to the Ruby tool runner. Is there a built-in method for compaction between turns, and what version has it?**

There is: `compact_before_next_turn()`. The Anthropic Ruby SDK added it to the tool runner in version 1.73.0, released 2026-09-22, so upgrade to that release or a later one if you are on something older.

Version 1.73.0 also brought two tool-related API features: inline tool definitions and tool-list pinning for MCP (Model Context Protocol). Both of those were added as beta features. The same release is the one that added support for the `claude-opus-5-5` model.